**Worked example: a `.env` file for a Zoom Phone app built with NextAuth**

Suppose a developer is building a Zoom Phone integration that signs users in with user OAuth, receives webhooks, uses Smart Embed and relies on NextAuth. Following the Zoom Phone reference in the partner-built Zoom plugin for Claude (anthropics/knowledge-work-plugins on GitHub), the file could look like this, with placeholders in angle brackets:

```bash
ZOOM_CLIENT_ID=<from App Credentials>
ZOOM_CLIENT_SECRET=<from App Credentials>
ZOOM_REDIRECT_URI=<OAuth callback URL>
ZOOM_WEBHOOK_SECRET=<Secret Token>
ZOOM_PHONE_SMART_EMBED_ORIGIN=https://applications.zoom.us
NEXTAUTH_URL=<value>
NEXTAUTH_SECRET=<value>
PORT=<value>
NODE_ENV=<value>
```

`ZOOM_REDIRECT_URI` has to be present because this app uses user OAuth, the case in which the callback URL is required. The developer looks it up in the OAuth redirect/allow list in Zoom Marketplace.

The webhook line follows a recommendation: the secret is used for webhook signature verification. The developer chose the name `ZOOM_WEBHOOK_SECRET`, and `WEBHOOK_SECRET_TOKEN` is the listed alternative. The value comes from Zoom Marketplace -> Features -> Event Subscriptions -> Secret Token.

Only one line has a value fixed by the reference. `ZOOM_PHONE_SMART_EMBED_ORIGIN`, which is also recommended, defines the allowed postMessage origin for Smart Embed and is set to `https://applications.zoom.us`.

The last four lines are the common runtime keys. The two `NEXTAUTH_` variables are included because this app uses NextAuth, and an app without NextAuth would omit them. `PORT` and `NODE_ENV` carry no such condition.